**Q: If I rename `ant__search_orders` to `search_orders`, can our client drop the old name immediately? We have sessions in flight on self-hosted Claude Managed Agents.**

Keep the old name for now. Releases after 0.17.0 disallowed custom tool names that begin with `ant__`, and an agent with such a tool can't start sessions, so the rename is required. Do it in this order:

1. Create a new agent version in which the tool is called `search_orders`.
2. Point coordinators and clients to that version.
3. Have clients handle both `ant__search_orders` and `search_orders`.

Clients need to accept both names until the existing sessions end. After those sessions are gone, you can remove the handling for the `ant__` name.